Before an agent loop on the Claude Messages API shuts down, it has to check whether any tool call still lacks a final result. The check matters for async tools, where a slow call is first answered with `status: "running"` and its outcome follows in a later message. A response from Claude that contains no tool call can arrive while such a call is unfinished, and stopping there leaves the outcome unsent. That response has the `stop_reason` `end_turn`, so this value alone is no reason to exit.